# Worked Example: A Search-Only Jira Role on Claude Enterprise

A support team should be able to search Jira from Claude and do nothing else there. An Owner has already added the Jira connector under Organization settings > Connectors.

**Create the role.** In Organization settings > Roles, the admin clicks "Add role," names it "Support," enables its capabilities, and opens the Connectors tab.

**Set the baseline.** The admin sets the **All connectors** row to "Blocked." That row applies one level to every connector, including ones added later, so new connectors start hidden for this role. In the same row the admin chooses Individually as the connection method, which means members sign in with their own accounts. Like the permission level, this method covers current and future connectors and can be overridden on a single connector. The other choice there is Managed authorization (beta), which connects members through the identity provider.

**Override Jira.** Setting Jira to "Custom" reveals its tools as separate rows:

| Jira tool | Level |
|---|---|
| `search_issues` | Needs approval |
| Every other tool | Blocked |

**Attach the role to people.** In Organization settings > Groups, the admin clicks "Add group," creates a group for the support team, assigns it to the Support role, and adds the members. Their role must then be set to "Custom" for the permissions to apply.

**Result.** Members confirm each search call. Because Claude sees only the granted tool, asking it to create a ticket returns "I don't have a tool for that" rather than an error. A member who also holds another role with broader Jira access keeps that access, since the most permissive grant applies.